**Marketplace source values: `manual`, `github`, `gitlab`, `public_git`**

The source of a plugin marketplace, in the Claude Enterprise Plugins API, says how plugins get into that container. A source of `manual` means they are uploaded. Those uploads happen in claude.ai or, when the marketplace belongs to the organization, through the Plugins API. The other three values, `github`, `gitlab` and `public_git`, mean the plugins are synchronized from a Git repository that the marketplace's owner connected.